`ResourceNotFoundException`, when it comes back from the command below, means AWS doesn't offer the Zero Data Retention for Platforms program on Amazon Bedrock to that AWS account.

```bash
aws bedrock start-trusted-access-program-account-application \
  --program-identifier anthropic-zdr-platform \
  --region us-east-1
```

Respond by sending the AWS account ID to your Anthropic account team. A gap in the Bedrock console is handled differently: if the **Trusted access programs** page lacks the program, the **Request access** button or the **Opt in** button, carry out that step with the AWS CLI.